# Decision guide: OpenTelemetry or the Analytics API for Claude Code plugin data

An administrator who wants plugin cost and usage across every machine in an organization has two sources to pick from.

| | OpenTelemetry events | Analytics API |
| :- | :- | :- |
| Where the data lives | Your own backend | Anthropic's records |
| Setup | Configure an exporter so Claude Code sends events | No exporter; an API key with the `read:analytics` scope |

**Choose the Analytics API when** you are on the Enterprise plan and want to know which plugins the organization installs and invokes without running an exporter. `GET /v1/organizations/analytics/plugins` returns install and invocation counts per plugin and per day, covering both Claude Code and Cowork. The counts can be grouped by user, RBAC group, or product. A Primary Owner has to create the API key. Activity that reaches Anthropic with no plugin name is pooled in a single aggregate row called `third-party`.

**Choose OpenTelemetry when** you want events delivered to a backend you operate, and plan around two limits.

The first limit concerns names. Plugins from official-tier marketplaces send their plugin name and marketplace name verbatim. For any other plugin that isn't built in, plugin and skill events redact or omit `plugin.name` and `marketplace.name` by default. Plugins from your organization's own marketplace fall in that redacted group.

The second limit concerns hooks. The `claude_code.hook_plugin_metrics` event carries what a plugin's hooks report, but Claude Code emits it only for hooks in official-marketplace plugins. A dashboard built on that event will have nothing for hooks in a plugin from your own marketplace.